Where should the password go? A developer building a Claude agent for a plant nursery's wholesale orders has an MCP (Model Context Protocol) server in front of the order system, and his first draft puts the token right beside the server's address in the agent's definition.

Claude Managed Agents separates the two. The MCP server is declared on the agent, while its credentials are injected from a vault at the session. A vault is the resource that holds those credentials. He creates a vault, adds the order system's credential to it, and has it supplied at the session. Later upkeep also happens through vault operations: rotating a credential, OAuth refresh and archiving. The agent keeps only the server declaration.